**Why a Claude Code permission dialog differs from what a hook receives**

A dialog may show **Yes, and switch to auto mode** although the `PermissionRequest` hook's input has no matching entry; that option switches the permission mode directly rather than through a permission update. The reverse happens too: with `allowManagedPermissionRulesOnly`, rule-saving options disappear from the dialog while the hook still sees their suggestions. The file-edit dialog ignores the suggestions entirely and works from the request. Every dialog assembles its own choices, so a hook can't reconstruct them exactly from the `permission_suggestions` array.